The Chatbase MCP server lets Claude manage the support agents in a Chatbase workspace, where an agent is an AI chatbot trained on a team's own material. Claude can create new agents, clone existing ones and update them, and it can configure their actions and widgets. Chatbase's Claude marketplace listing gives one agent per store, per brand or per agency client as examples of how this might be used.